A graduate student named Tomasz deployed an agent demo on Cloudflare and asked the agent to run a shell command. Writing and searching files had worked, but the command came back as "not available", and he suspects a broken deploy.

Nothing is broken. In the Cloudflare Worker self-hosted sandbox demo in anthropics/claude-quickstarts, there is no container and no real shell. The `read`, `write`, `edit`, `glob` and `grep` tools operate on a `Map<string, string>` held in the Durable Object that runs the session, so file tasks succeed against that fake filesystem. The `bash` tool is a stub that returns "not available". Tomasz can keep using this variant for file-only tasks. For a real shell, the demo's README directs him to the Containers, Vercel, Modal or Daytona variant instead.